A developer on an engineering firm's IT team has sketched separate prompt checkers: a browser add-on, a terminal wrapper, a Slack bot and something still undecided for phones.

A single Inference hook covers those surfaces. The feature calls the organization's AI security server for an allow or deny verdict from Anthropic's side, and one hook governs conversations across all Claude products in a Claude Enterprise organization. The products include claude.ai, Cowork, Claude Code, Claude for Microsoft 365, Claude Tag and Claude in Chrome, and that list isn't exhaustive. Coverage holds on the web, in the desktop or mobile apps, in the CLI and in Slack.

File checks, the beta capability that vets a file before it is stored, reach less far. They apply only to some claude.ai uploads, so they miss other uploads and other ways that content reaches Claude.